**A new repo took our old repo's name. How do I point a Claude Tag Bundle at it?**

*The Bundle held `acme/api`. We renamed it `acme/api-v1`, and a different repo is now `acme/api`. I want write access on the new one only.*

It takes two Update Bundle Repositories requests in the Claude Tag API (beta, Claude Enterprise only). A write access list of `["acme/api"]` sent straight away returns `repository_renamed`, mapping `acme/api` to `acme/api-v1`. Sending `["acme/api-v1"]` changes nothing. Sending both names grants both repositories, so start there:

```json
{"repositories": ["acme/api", "acme/api-v1"]}
```

Then drop the renamed repository in the next request:

```json
{"repositories": ["acme/api"]}
```

After the second request, the write access list grants only the repository that took the name.